Commands are the way two Claude Platform tools operate, and a second detail tells them apart. If the command set is paired with a directory structure and implementation patterns, the tool in question is the Memory tool. Where the commands come with a schema and a reference implementation to work from, the developer is looking at the Text Editor tool.